**`docker compose logs migrate cma-server`**

`docker compose logs migrate cma-server` prints two logs for self-hosted Claude Managed Agents on Docker Compose. One is the migration log, which records the database schema change that runs before the servers start. The other is the server log, which records what happens after that point. Run it in the Compose directory, meaning the one that contains `docker-compose.yml`:

```bash
docker compose logs migrate cma-server
```